**Scope of `roles/claude.user` across workspaces**

`roles/claude.user`, granted to a self-hosted Claude Managed Agents (beta) worker on Claude Models on Google Cloud (Anthropic managed), covers every workspace in the Google Cloud project. It is not limited to one workspace. Each team that needs separate access should therefore get its own project, and a separate project also means a separate Anthropic organization.